Someone who wants to make a Bitly link, follow how it performs, or maintain a QR Code without leaving Claude has a plugin listed for that purpose. Creating, tracking and managing both links and QR Codes can happen directly from Claude, with no change of context. The Claude marketplace carries this offering as the Bitly plugin, at the address claude.com/marketplace/plugins/bitly.